**Writing a runbook for `cma-sandboxes`. What are the setup and teardown steps on the Helm side?**

Anthropic publishes this Claude Managed Agents (beta) chart at an OCI address. With your settings in `cma-values.yaml`, install it like this:

```bash
helm install cma \
  oci://us-docker.pkg.dev/anthropic-public-registry/sandboxes/charts/cma-sandboxes \
  --version 0.1.2 \
  --namespace cma \
  -f cma-values.yaml \
  --wait
```

Follow that with the preflight check from the chart's install guide on GitHub. Teardown takes more than one command. Running `helm uninstall` by itself removes the network policies, yet the sessions' sandboxes stay up with no policies around them. Have the runbook stop the dispatcher and delete the sandboxes beforehand, in the order given under Removal in the install guide.